A new hire at a surf-forecast startup is told only that "we get Claude through Google Cloud, the kind Anthropic manages." She has to add daily wave summaries in her team's language and does not know which class to construct or how it signs in.

The offering is Claude Models on Google Cloud (Anthropic managed), and its SDK client is `AnthropicGoogleCloud`. The page she needs is `https://platform.claude.com/docs/en/build-with-claude/claude-models-on-google-cloud/anthropic-managed.md`.

It documents four things: the `AnthropicGoogleCloud` client per language, the credentials it uses, its settings, and the features that are unsupported there. She copies the client setup for her language, supplies credentials and settings as described, and reads the unsupported features before designing the summaries, so the design does not rest on something this platform lacks. Like other docs URLs ending in `.md`, the address returns Markdown when fetched with `curl`.